**Q: I got a webhook with the type `external_storage.failed` and an ID starting with `estrg_`. What does it mean, and how will I know when it's fixed?**

In the Claude API's beta webhooks, `external_storage.failed` means that the bucket of an External Storage failed Anthropic's check. The `estrg_...` value is the `external_storage_id` field, which identifies the External Storage concerned.

Its counterpart is `external_storage.recovered`, the event type for an External Storage whose bucket passes the check again. Watch for that type with the same `external_storage_id`. The two events have identical data fields besides `type`: `external_storage_id`, `organization_id` and `id`. The `id` field inside `data` is deprecated, so match on `external_storage_id`. Neither event includes a `workspace_id`.